**Questions and answers for reviewing a Zoom Video SDK Flutter design**

The answers below give the position of the video-sdk skill in the Zoom plugin, a partner-built Claude plugin in Anthropic's knowledge-work-plugins GitHub repository.

*What parts make up the Flutter wrapper?*
The skill counts four layers. They are a core platform wrapper (`ZoomVideoSdk` plus the platform channel), the session object with its user and session state models, a set of domain helpers, and an event channel.

*Which features have a domain helper?*
Helpers cover audio, video, chat and share, as well as recording, live transcription, phone and subsession.

*In what order should an operation proceed?*
The app begins by resolving a helper or session object and then invokes an async method. After that it processes the event callback along with the state transitions, and it finishes by updating the UI or store from the event payload. A chat feature, for example, would start by resolving the chat helper and end with an update drawn from the payload of an event.

*How should calls to the helpers be arranged?*
The skill advises isolating them behind adapter methods, which are the app's own wrappers around the helper calls, in order to make upgrades easier.

*Where should events be translated into state?*
Event-to-state mapping should be kept centralized, according to the skill's design guidance.

*How should the app regard the SDK's enums and errors?*
The guidance is to treat both as versioned contracts.